**Staying alive after Claude stops talking**

"The engine is reviewing your tournament games," a chess-coaching app's assistant says, and it calls no tool. The review needs up to 20 minutes, but the Python program gives up after 10. With async tools on the Messages API, an ended turn doesn't end the work, and Anthropic's Python loop has a separate limit for this case:

```python
MAX_WAIT_SECONDS = 600
MAX_IDLE_SECONDS = 1800

if not calls:
    add_response(response.content)
    late_results = take_finished(MAX_IDLE_SECONDS)
    if not late_results:
        return
    add_results(late_results)
    continue
```

`MAX_WAIT_SECONDS` caps a single hold of Claude's `wait` call. `MAX_IDLE_SECONDS` applies when `calls`, the response's `tool_use` blocks, is empty. `take_finished` waits up to that long for a running call to finish, and `add_results` puts the late results in a `user` message for the next request. With no results, the loop exits. Choose an idle limit longer than your slowest tool takes.